Curious how often Claude Code sends a helper off to explore her large monorepo, a backend engineer has been tallying it on paper. She wants an automatic count for that one kind of helper only.

The helpers are subagents, which run tasks in isolated contexts, and a Claude Code hook (a shell command run at a lifecycle event) can do the counting. On the `SubagentStart` and `SubagentStop` events, the `matcher` field filters on agent type: `general-purpose`, `Explore`, `Plan`, or custom agent names.

```json
{
  "hooks": {
    "SubagentStart": [
      {
        "matcher": "Explore",
        "hooks": [
          { "type": "command", "command": "date >> ~/explore-runs.txt" }
        ]
      }
    ]
  }
}
```

If she later wants to count compactions as well, the `PreCompact` and `PostCompact` events take different matcher values. They filter on what triggered compaction, either `manual` or `auto`.